# How to fix "Invalid API key" in Claude Code

```text
Invalid API key · Fix external API key
```

Claude Code prints this message in two situations. Either the API rejected a key that came from the `ANTHROPIC_API_KEY` environment variable or from an `apiKeyHelper` script (a command, named in your settings, that prints a key), or Claude Code itself blocked a key from `ANTHROPIC_API_KEY` before sending it.

1. **Read to the end of the message.** If it continues with a description like `Invalid X-Api-Key header value from ANTHROPIC_API_KEY: it contains a line break at character 41 (120 characters on 2 lines).`, the key never reached the API. Claude Code found a character that HTTP headers can't carry and stopped the request, so the variable's value needs fixing.
2. **Check the key itself.** Look for typos, and confirm in the Console that the key has not been revoked.
3. **Look for a key you didn't set.** direnv, dotenv shell plugins, and IDE terminals can load a stale key from a `.env` file in your project. List the variables in the same shell:

   ```bash
   env | grep ANTHROPIC
   ```

   In PowerShell, use:

   ```powershell
   Get-ChildItem Env:ANTHROPIC*
   ```
4. **Test the helper.** When the key comes from `apiKeyHelper`, run the script directly and confirm that it prints a valid key on stdout.
5. **Confirm the active credential.** Run `/status` to see which source Claude Code is actually using.

If you would rather authenticate with your subscription, unset `ANTHROPIC_API_KEY` and run `/login`.